Contextual embeddings plus reranking was the top-scoring approach in the Claude Cookbook guide "Enhancing RAG with contextual retrieval" (September 13, 2024). It embeds chunks with added context, then has Cohere's `rerank-english-v3.0` pick the best candidates. On the 248-query codebase evaluation it reached 92.15% Pass@5, 95.26% Pass@10 and 97.45% Pass@20, where Pass@k checks whether the correct chunk is among the first k retrieved. At k=10, failures fell to 4.74% from the 12.85% seen with baseline RAG.